**How to prepare Claude Cowork for postmortem writing**

These steps give Claude Cowork the evidence and the format it needs to draft incident postmortems.

1. **Add connectors.** A connector lets Claude work directly with one of your systems, and you add one for each tool you want Claude to use. You control permissions and access.
   - Slack: reads the incident channel end to end and pulls every timestamp, decision, and status update.
   - PagerDuty: pulls the alert timeline, who was paged, and when the incident was acknowledged and resolved.
   - Datadog (optional): attaches the error-rate and latency graphs for the impact window.

2. **Set a working folder.** Drag your postmortem template, the runbook, and any log exports or graph screenshots into one folder, then point Claude at it. The folder serves as both input and output. Claude reads the template from it and writes the draft, the timeline, and the action-item tracker back to it.

3. **Create a project from the incidents folder.** The project keeps your template, severity definitions, and blameless-language guide attached. With the template as context, the output lands in your own sections, uses your severity scale, and follows your action-item format.

4. **Share the team's skill.** The Engineering plugin includes `/incident-response`, a skill you can customize. Once customized, it carries your template, severity definitions, and blameless-language rules. Sharing it with teammates means every on-call engineer writes the postmortem the same way, and the review meeting starts at "is this right" instead of "who's writing this up."